Before a meeting, a data scientist wants to know whether she has time to score her question-answering pipeline, and whether she can watch the results arrive.

The end-to-end evaluation in the Claude Cookbook guide "Retrieval augmented generation" (July 2, 2024) gives her a yardstick. It runs over 100 questions and prints a running accuracy along the way:

```
Processed 20/100 questions. Current Accuracy: 0.7000
```

In the recorded run, which used Claude 3 Haiku to generate answers and Claude 3.5 Sonnet to judge them, each question took roughly 5 to 6 seconds. The running figure moves: it read 0.8000 after 10 questions and 0.7000 after 20. The evaluation mirrors a production system and can take a while. A full run may hit rate limits depending on the usage tier, and skipping it is a reasonable way to conserve tokens. Current models will give different absolute values.